Release 0.16.0 of self-hosted Claude Managed Agents, along with every earlier release, carries an extra upgrade task for operators whose server traffic crosses a proxy, a firewall, or a model gateway. The task covers both directions: requests arriving at the server and model calls leaving it for the inference provider. The default timing is to complete the work while the old release still runs and to edit settings only in the files belonging to the new release. A specific procedure can override that default, as the Kubernetes dispatcher proxy change does by editing both releases' sandbox values files.